Routing a conversation to a second Claude model can drop earlier thinking blocks even though your request-building code is correct. If the new model cannot read a block, the Messages API reports `model_binding_mismatch`, and there is no defect to fix in the harness. Rewriting turns that were already sent is the case that calls for a code change. In the `input_transformations` array, returned with the beta header `thinking-binding-controls-2026-08-01`, that case carries the reason `prefix_binding_mismatch`.